**Q: Bit nervous about this. If I ask Claude on my iPhone to write an email to my manager, does it just fire it off before I've seen it?**

It doesn't. You send the message yourself. In the Claude iOS app, on any Claude plan, texts and emails go through these steps:

1. Ask Claude for a draft, for example "Draft an email to my manager explaining that I'll be late to the morning meeting due to a doctor's appointment."
2. Claude prepares the message and shows a preview.
3. Tap the message card, which opens the Messages app or Mail app with the content pre-filled.
4. Read it over and change anything you like.
5. Send it as you normally would.

You see the text twice before it goes anywhere, once in the preview and again in Messages or Mail.